**Q: How do I get the gift pyramid out of my Claude chat and onto a slide for the board meeting?**

Hover over it. When Claude has drawn a gift pyramid inline in the Claude app (the tiered view of the gifts and qualified prospects that a campaign goal requires), moving your pointer over the visual brings up options to copy it as an image. You can then paste that image into a deck for your board or campaign committee. Since the pyramid rebuilds whenever you drag the goal slider, set the slider to the goal you plan to present, such as $2M, before you copy.